**Q: I keep hearing about Claude Design. What is it for, and is it where I'd make a pitch deck?**

Claude Design is a tool for producing on-brand designs, prototypes, and interactive microsites by talking with Claude. You explain what you want in conversation, and Claude builds it for your team. It gives the best results once your organization has a design system set up, because that system keeps each project consistent with your brand, typography, color palette, and component patterns.

For a pitch deck, use Claude Slides instead. Presentations now have that dedicated tool, so slide work goes to Claude Slides, while prototypes, microsites, and other design projects belong in Claude Design.